`/ip-legal:portfolio --audit` runs the broader health check of the portfolio skill in the ip-legal plugin of Anthropic's claude-for-legal repository. It covers six areas: deadline hygiene, registration gaps, use-in-commerce questions on marks approaching their §8 filing (the US Declaration of Use), owner inconsistencies, the expiration horizon and unwatched marks.

```
/ip-legal:portfolio --audit
```